One Python function can drop from Claude fast mode to standard speed on `anthropic.RateLimitError`, give up immediately on an `anthropic.APIStatusError` under 500, and resend after other status errors or `anthropic.APIConnectionError` until attempts run out. A rate limit error at standard speed is raised. Recursion does the work in `create_message_with_fast_fallback`:

```python
client = anthropic.Anthropic()


def create_message_with_fast_fallback(max_retries=0, max_attempts=3, **params):
    try:
        return client.with_options(max_retries=max_retries).messages.create(**params)
    except anthropic.RateLimitError:
        if params.get("speed") == "fast":
            del params["speed"]
            return create_message_with_fast_fallback(max_retries=max_retries, **params)
        raise
    except (
        anthropic.APIStatusError,
        anthropic.APIConnectionError,
    ) as error:
        if isinstance(error, anthropic.APIStatusError) and error.status_code < 500:
            raise
        if max_attempts > 1:
            return create_message_with_fast_fallback(
                max_retries=max_retries, max_attempts=max_attempts - 1, **params
            )
        raise


message = create_message_with_fast_fallback(
    model="claude-opus-5-5",
    max_tokens=1024,
    messages=[{"role": "user", "content": "Hello"}],
    speed="fast",
    max_retries=0,
)
```